**What is `mcp_toolset` for? It showed up in a design doc for Claude Managed Agents next to `agent_toolset_20260401`.**

They are different tool types. `agent_toolset_20260401` holds Anthropic's prebuilt tools, such as `bash` and `read`. `mcp_toolset` gives an agent the capabilities that connected MCP servers expose. Access is granted per server through the toolset, so with an issue-tracker server and a wiki server, each one gets its own grant, and granting one does not cover the other. Anthropic's orchestration layer runs MCP tool calls. That separates them from custom tools, where your application handles the call and returns the result.